A member who signs in to Claude Code or Claude Desktop with a Claude Console account and uses the default workspace generates usage that the organization's spend limit covers. So do Claude Managed Agents sessions and Claude Console activity such as playground in that workspace. A different cap might neither count nor stop any of this usage, namely a spend limit set on the default workspace itself.